Counting tokens from individual Claude API responses is not the only way to measure consumption. A Claude Console organization can retrieve precise token counts and usage patterns programmatically from Anthropic. Finance and accounting teams have a related need, which is checking that internal records agree with Anthropic billing. Both jobs are served by the legacy Usage and Cost API, through `/v1/organizations/usage_report/messages` for usage and `/v1/organizations/cost_report` for cost.